Exit code 143 from a `claude -p` run, Claude Code's non-interactive mode, comes with a turn that was left incomplete and has no recorded result. Anyone who wants that turn ended should first send SIGINT, or call `interrupt()` in the Agent SDK, and only afterward stop the process. The signal that produces code 143, whether it comes from `kill` or from a process supervisor, is SIGTERM.